**Open source licenses and intellectual property clauses**

Classifying open source licenses against the user's deployment model is the purpose of `/ip-legal:oss-review`, the command for the OSS Compliance Checker. A review of clauses on assignment, ownership, license grants, warranties and indemnities comes from `/ip-legal:ip-clause-review`, which runs the IP Clause Reviewer. Anthropic's Claude for Legal places both agents in its `ip-legal` plugin, and their output is a draft that a lawyer reviews and verifies.